**Plugins that bundle your connector with others**

A plugin in Claude is a bundle of connectors and tools. Adding one that contains your connector along with others doesn't display the **Continue with Claude** dialog box (beta), though it can still come up later in the plugin's setup. Claude for iOS and Claude for Android don't display it either. Rule out timing first: confirm that Anthropic has turned the dialog box on, and if that happened less than 2 hours ago, wait and retry.